To put a warning of their own above the message box in Claude Desktop, for instance that an LLM gateway's spend limit is close, administrators supply a program that prints the line. They install it on the user's device, and Claude Desktop runs it and displays its printed line. This feature is called a status line. For a notice across the top of the window instead, the `banner` configuration key applies.